**Q: Total beginner here. The routes say `memory_stores` with an underscore, so what are the IAM action names called on Claude Platform on AWS?**

They follow the AWS `VerbNoun` convention, with no underscore, and sit under the `aws-external-anthropic` service prefix. Creating a store with `POST /v1/memory_stores` needs `CreateMemoryStore`, and listing stores with `GET /v1/memory_stores` needs `ListMemoryStores` (note the plural). The remaining four act on one store:

| Action | Route |
| --- | --- |
| `GetMemoryStore` | `GET /v1/memory_stores/{id}` |
| `UpdateMemoryStore` | `POST /v1/memory_stores/{id}` |
| `ArchiveMemoryStore` | `POST /v1/memory_stores/{id}/archive` |
| `DeleteMemoryStore` | `DELETE /v1/memory_stores/{id}` |

Written out in full for a policy, an action looks like `aws-external-anthropic:ListMemoryStores`.